**Which harness habits make Claude Sonnet 5.5 suspicious of real messages? I'd like to audit ours.**

Look for anything that puts text right after tool results, because that's what can lead Claude Sonnet 5.5 to misread a genuine message as prompt injection. Three patterns can cause it:

- a token countdown your harness adds after every tool result
- users sending messages while the model is partway through a multistep turn
- instructions or context added after the tool results on every step

A countdown or per-step instructions can put text there on every tool call. An occasional one-turn reminder, like a nudge to give a progress update, arrives far less often. If one of your own reminders draws this reaction, send it less often.